**Do I need a paid Claude plan to hook up my own MCP server?**

No. Custom connectors, which link Claude to a remote MCP server that you add yourself, are available to users on Free, Pro, Max, Ultra, Team, and Enterprise plans. They work on Claude, Cowork, and Claude Desktop. The Free plan has one limit: a Free user can have only one custom connector.

Be careful about which server you add. A custom connector can connect Claude to a service that Anthropic hasn't verified. Connect only to servers from organizations you trust, and review the authentication permissions carefully during setup.